`checkout`, a setting on the `github_repository` resource in Claude Managed Agents, names the branch or commit a session checks out, and so determines which repository skills load from `.claude/skills`. Without it, the default branch is used. The scan runs a single time, at session start, against the state checked out then. Later pushes are not picked up, so updated skills call for a new session, and a repository added to a session already running is not scanned at all.